**How Skills get applied in Claude for M365**

Skills, the reusable task recipes in the Claude for M365 add-ins, come into play in two ways. Claude applies relevant Skills automatically, based on what you are doing in Excel, PowerPoint, Word, or Outlook. You can also invoke a Skill directly, by typing `/` in the sidebar and selecting one from the list of Skills available for the app you're in.